An IT support technician gets a ticket: a teammate set up the Zoom plugin for Claude, restarted it, and isn't sure the Zoom server was picked up at all. Before trying any real request, the technician wants a check that shows whether the tools arrived.

The plugin's `zoom-mcp` skill calls this verifying discovery. The client should be able to see four tools from the Zoom MCP server: `recordings_list`, `search_meetings`, `get_meeting_assets` and `get_recording_resource`. Where the client allows raw protocol inspection, the technician can look at `tools/list`, which the skill names as the authoritative discovery source. That option applies only to clients that expose such inspection. The skill also documents the current catalog in `references/tools.md`, which gives her a list to compare against.